**Q: I submitted my Sign in with Claude app for review and forgot to include my connectors. Too late?**

Maybe not. While an OAuth app is in review in the Sign in with Claude beta, **Submit for review** under **Connectors** on the app's **Settings** tab in the Claude Console might be available. If so, use it from your organization's default workspace to add connectors to the same review.

This replaces only the step of including connectors when you publish. You still test each connector first, show the Claude sign-in button to everyone as soon as the app's status is **Active**, and check each connector's status afterward.